**Anything GPL among the tools in Anthropic's PDF skill reference? qpdf?**

One entry is GPL, and it is poppler-utils. The license list in `skills/pdf/REFERENCE.md`, the PDF skill's advanced reference in the anthropics/skills repository, gives poppler-utils as GPL-2 License. It is the only GPL-licensed item among the eight listed. qpdf, the command-line tool that the reference uses for repairing corrupted PDFs and splitting large files, is listed under the Apache License. The other six entries (pypdf, pdfplumber, pypdfium2, reportlab, pdf-lib and pdfjs-dist) are given as BSD, MIT, Apache or Apache/BSD.